**Seeing what fills the context window from Python**

In an interactive Claude Code session, `/context` displays how the context window is being used. Python Agent SDK code can obtain that data, split by category, skill, and tool, as a `ContextUsageResponse` from `get_context_usage()` on `ClaudeSDKClient`. Producing the figures involves several token-counting API requests by Claude Code, none of which show up among the streamed messages.

```python
import asyncio
from claude_agent_sdk import ClaudeSDKClient


async def main():
    async with ClaudeSDKClient() as client:
        usage = await client.get_context_usage()
        print(usage)


asyncio.run(main())
```